A principal investigator wants to send the study-design chapters of a draft to one reviewer and the whole document to another. She is looking at a folder of files and cannot tell which is which.

Her draft came from the clinical-trial-protocol-skill in Anthropic's anthropics/healthcare repository, which saves its work as files called waypoints in the `waypoints/` directory. The protocol text is written in three parts:

- `02_protocol_foundation.md` holds sections 1-6, from Step 2.
- `03_protocol_intervention.md` holds sections 7-8, from Step 3.
- `04_protocol_operations.md` holds sections 9-12, from Step 4.

The complete protocol is concatenated, meaning joined into one file, in Step 4 and saved as `02_protocol_draft.md`. Despite the `02` in its name, that file comes from Step 4. The first reviewer gets `02_protocol_foundation.md`, which covers foundation, design and population, and the second gets `02_protocol_draft.md`.